An engineering manager, Olu, wants medium-severity security flaws to stop a merge in the billing service, not just the worst ones.

The Claude Security GitHub Action, from the Claude Security plugin for Claude Code, has a `fail_on` input that sets which findings fail the job:

- `confident-high`: CRITICAL or HIGH, of high confidence
- `high`: any CRITICAL or HIGH (the default)
- `medium`: any CRITICAL, HIGH or MEDIUM
- `any`: any finding
- `never`: no finding

Olu uncomments this line under the scan step's `with:` block:

```yaml
fail_on: medium
```

A failed job does not block anything by itself. The findings block the merge only if the `claude-security` job is made a required status check, so Olu sets that too. AI agents set each severity and confidence, and both can change between runs. `medium` catches more flaws and blocks more merges.